An analyst in a university's security operations team realizes that several AI agents now act across campus systems, and he has no clear picture of what they are doing. Anthropic's webinar "How Anthropic secures its agents," scheduled for January 20, 2027, addresses this under the heading "See what your agents do." Its recommendation has two parts. Send every agent action to the organization's SIEM, the security information and event management system that collects and analyzes security logs. Then treat unusual agent behavior as insider risk, the kind of risk posed by someone who already has access. Monitoring is one of the three layers Anthropic says it stacks, alongside the model and its safeguards and the controls the user runs. For the analyst, that means routing all agent actions, not just some, into the SIEM.